Two developers at an agency that builds online shops had a shortcut: one created a key in their Claude Console organization's Claude Code workspace, and the other borrowed it for her own work. The day the first developer was removed from the organization, the key quit. She was puzzled, having heard that keys in workspaces outlast departures.

Ordinary workspace API keys do continue to work when a user is removed. The Claude Code workspace follows its own rule: each key there is bound to the member who created it and stops working when that member is removed.

The remaining developer needs a key bound to her own membership. For the agency's offboarding script, which removes members through the Admin API (Claude Platform's programmatic interface for organization management), this means that a departing member's Claude Code workspace keys end with the removal, and anyone depending on them loses access at that moment.